Dashboards at Daniel's online furniture shop have grown slow. They read large Databricks tables of orders, several charts hit the same dataset again and again, and a few queries do heavy computation. He wants to know where to start tuning.

The `sql-queries` skill in Anthropic's data plugin offers four performance tips for Databricks SQL. The first is to use Delta Lake's `OPTIMIZE` and `ZORDER` for query performance. The second is to leverage the Photon engine for compute-intensive queries, which fits Daniel's heavy calculations. The third is to use `CACHE TABLE` for frequently accessed datasets, such as the one his charts share. The fourth is to partition by low-cardinality date columns, meaning date columns with relatively few distinct values.

These tips are specific to Databricks. The skill gives other warehouses separate advice, such as clustering keys for Snowflake and sort keys for Redshift.